**Q: How do I start a launch review in the product-legal plugin, and what do I pass it?**

Use the slash command `/product-legal:launch-review`, which runs the launch-review skill from Anthropic's claude-for-legal repository. Its argument can be any of three things: a PRD (product requirements document) file, a Drive link, or a launch tracker ticket ID. With a ticket, the call looks like this:

```
/product-legal:launch-review PROJ-1234
```

The skill is also meant for plainly worded requests such as "review this launch", "legal review for [feature]", "can we ship this" or "what are the legal issues with [product]". A reference to a launch tracker ticket or PRD that needs a category-by-category review memo is another intended trigger.